Create, continue and replay are the three operations of a message thread, the Claude Messages API beta that keeps a conversation on the server for a short time. Create sends the full conversation along with `system` and `tools`. Continue sends only the messages added since the previous response, plus that response's `id`. Replay is used once the API can no longer continue the thread: it is a new create request that carries the full conversation again. Every request of a thread needs the `message-threads-2026-08-12` beta header.